**Is the tunnel check a standalone procedure or part of something bigger?**

*Writing our runbook for Claude Enterprise MCP tunnel compromises. Where does the certificate and token check slot in?*

Model it as a subroutine. The check, in which the engineer lists the expected certificate authorities (CAs) and an Owner compares them with the tunnel's page and reviews its tokens, runs when a step of the compromise response calls for it. The step where the Owner archives the tunnel is one such caller. When the check ends, go back to the step that sent you there and continue from it.

Add one shortcut to the runbook: a tunnel that has already failed the check needs no second check, even if a later step points to the check again.